**The matching rule for Claude Tag's `match` object**

`match` selects the requests that a domain entry (an allow or block entry in a Claude Tag Bundle) applies to, using the lists `hosts`, `ports`, `methods` and `path_patterns`. Items within a list are alternatives, so one fit is enough. The lists themselves are all mandatory for the request, and failing any of them means no match. The entry below matches `GET` or `POST` to either host, but not `DELETE`. The Claude Tag API is in beta for Claude Enterprise organizations only.

```json
{"match": {"hosts": ["a.example.com", "b.example.com"], "methods": ["GET", "POST"]}, "action": {"type": "allow"}}
```